The `date` query parameter of the Claude API's Get Chat Project Usage endpoint (Claude Enterprise plan, `read:analytics` scope) selects the day to get project activity for. Its value is a UTC date in YYYY-MM-DD format, no earlier than 2026-01-01. Data is typically available with a 1-day lag, though the lag varies by query, and the error for a too-recent date names the latest available day. Figures may be revised by a few percent over the following days.

```
GET /v1/organizations/analytics/apps/chat/projects?date=2026-02-10
```